**Q: Our MCP server sits in front of AWS Step Functions, which already has execution ARNs. How does that fit with a design where the client invents the task ID?**

This is the main trade-off acknowledged in SEP-1686, the Model Context Protocol tasks proposal created 2025-10-20. Because clients generate task IDs in that design, a server wrapping a workflow system that has its own identifiers generally maintains a mapping between the two sets.

The proposal uses your exact case as its example. The server receives a client-generated task ID such as `"client-abc-123"` and tracks that it corresponds to the Step Functions execution ARN `"arn:aws:states:...:exec-xyz"`.

SEP-1686 is preserved as a historical record of the experimental tasks feature in the `2025-11-25` specification, so it does not reflect protocol changes made after it was finalized.